Keeping data safe is the reason Anthropic advises users to stick to trusted sources and to think carefully about what they let Claude load. The concern arises because one feature gives Claude access to execute code. That feature is Agent Skills, in which folders of instructions, scripts, and resources extend what Claude can do on specific tasks.